An organization's zero data retention can apply to a Workspace while External Storage remains attached. The Anthropic Terraform provider reports this situation through its `anthropic_beta_workspaces` data source, in the attribute that covers the data Anthropic's safeguards systems retain for each Workspace. That attribute is `safeguards_storage`, inside `items.inference_data_privacy`, and the nested attribute that signals zero data retention is `none`. A change made recently may not be in effect yet.